Site manager Halima often records short spoken messages in Slack while walking between buildings, because typing is awkward. She asks whether Claude can work from those recordings as it does from her written messages.

The Claude Code 2.1.300 changelog added support for Slack voice clips in Claude in Slack, listed under Claude Tag. The mechanism is specific: Claude reads Slack's transcript of a clip, meaning the text version that Slack itself holds. The support comes with a condition, since Claude reads that transcript when Slack has one.

For Halima, what matters is whether Slack has a transcript for a given clip. When it does, Claude can read what she said from that text. For a clip without one, she can type the request instead.